**Tunnels API header set**

The header set for the Tunnels REST API (`/v1/tunnels`, MCP tunnels on Claude Platform, research preview) has three entries, all required on every request:

```http
anthropic-beta: mcp-tunnels-2026-06-22
anthropic-version: 2026-10-21
Authorization: Bearer <token>
```

`<token>` stands for the token exchanged through Workload Identity Federation (WIF), with the `workspace:manage_tunnels` scope. These values are for Claude Platform; tunnels in Claude Enterprise have separate tunnel credentials.